**`manage_genomes.py` in the nextflow-development skill**

`scripts/manage_genomes.py` is the script that the nextflow-development skill uses at the start of Step 5 (Configure & Run) to handle reference genomes. The skill belongs to the bio-research plugin in Anthropic's knowledge-work-plugins repository and runs nf-core bioinformatics pipelines. The script's `check` subcommand reports on a genome's availability, and its `download` subcommand fetches a genome that is not installed.

```bash
python scripts/manage_genomes.py check <genome>
# If not installed:
python scripts/manage_genomes.py download <genome>
```